An online-course builder finishes outlining and moves to quiz writing, which calls for another system prompt and toolset. The conversation was condensed recently, with several reasoning-heavy turns left intact after the summary.

Swapping `system` or `tools` at this point has one consequence under on-demand compaction on the Claude API (beta `compact-2026-09-04`): it can invalidate the thinking in those kept turns. It has no other effect, and the `compaction` block is still accepted.

To make the change without losing any thinking, reorder the steps:

1. Send a compaction request covering the whole conversation, under the current `system` and `tools`, so that no turns are kept.
2. On the next request, put the new block first and use the new `system` and `tools`.

With no kept turns, no thinking remains for the change to invalidate.